**Will a yes/no field come back as the string "true"?**

*I've been burned by model output like `"yes"` and `"true"` in quotes, so I assume I must convert flags myself when I pull data from free text with Claude.*

Structured outputs with a raw JSON schema return typed fields. Take this prompt sent to `claude-opus-5-6`: "Extract the key information from this email: John Smith (john@example.com) is interested in our Enterprise plan and wants to schedule a demo for next Tuesday at 2pm." The schema requires the strings `name`, `email` and `plan_interest` and the boolean `demo_requested`. After `json_decode()` in the PHP SDK example, `var_dump` prints:

```text
array(4) {
  ["name"]=>
  string(10) "John Smith"
  ["email"]=>
  string(16) "john@example.com"
  ["plan_interest"]=>
  string(10) "Enterprise"
  ["demo_requested"]=>
  bool(true)
}
```

The `bool(true)` line shows that `demo_requested` decodes to a real boolean.